**`onAuthenticationReturn()` and other Zoom Windows SDK callbacks**

`onAuthenticationReturn()`, `onMeetingStatusChanged()` and `onRawDataFrameReceived()` are Zoom Windows SDK callbacks that share one requirement: the app must be processing Windows messages whenever it waits for them. The Windows message loop guide in the Zoom plugin for Claude names these three and extends the rule to any other SDK callback. The reason is that the SDK dispatches callbacks through the Windows message pump.